**When the research tool turns up very little during a subpoena triage, what choices am I given?**

The subpoena-triage skill in anthropics/claude-for-legal scripts a message for thin research coverage. Claude opens with "The search returned [N] results from [tool]. Coverage appears thin for [rule / forum / variant]." It then offers four options:

1. Broaden the search query.
2. Try a different research tool.
3. Search the web, with results tagged `[web search — verify]` that should be checked against a primary source before anyone relies on them.
4. Stop there.

The message ends with "Which would you like?", and the choice belongs to the lawyer.